The Claude for Nonprofits plugin, a set of skills and connectors for Claude, comes with a recommended starting point. Its Claude changelog entry advises users to begin by asking Claude to map where their organization keeps its information. The reason given is that the plugin's other skills build on that map.